Migration to AWS, a no-cost plugin in the Claude plugin marketplace on claude.com, covers two starting platforms. Its listing says it "Supports GCP and Heroku migrations," meaning moves from Google Cloud Platform or from Heroku. The destination in both cases is Amazon Web Services (AWS). The plugin compares the current provider with AWS services and pricing before recommending whether to migrate.